A podcast producer's in-house developer needs their Windows tool to begin saving a Zoom interview and log the time it began. In the Zoom plugin from anthropics/knowledge-work-plugins, the Windows Meeting SDK example does this in `attemptToStartRecording()`.

```cpp
void attemptToStartRecording() {
    if (!g_recordController) return;

    if (!canStartRecording()) {
        return;  // Permission request will trigger callback when granted
    }

    time_t startTime;
    SDKError err = g_recordController->StartRecording(startTime);

    if (err == SDKERR_SUCCESS) {
        std::cout << "Recording started at: " << startTime << std::endl;
    }
}
```

`canStartRecording()` is the example's permission check. When it passes, the function declares a `time_t` and hands it to `StartRecording`, which takes it by reference and fills in the start time. When the check fails, the function returns. If that failure sent a permission request to the host, the privilege-granted callback calls `attemptToStartRecording()` again once the host agrees.